Remote MCP (Model Context Protocol) servers are internet-hosted servers that give Claude tools, prompts and resources, and they can integrate with a wide variety of services. Examples include project management tools, documentation systems and code repositories. The list is not limited to those three categories, because a remote MCP server can integrate with any other API-enabled service as well.